**Workspace folders in Claude Desktop on third-party (3P)**

Claude Desktop on third-party (3P) works directly with the files on a user's computer, as standard Claude Desktop does. The unit of access is the workspace folder. A user attaches one or more of these folders to a session, and the agent can then read, create, and modify files inside them. It can also run code against those files inside the sandbox VM.

Administrators control which paths qualify through `allowedWorkspaceFolders`, a setting in the managed configuration. It has three states.

**Unset.** Users can attach folders that their operating-system account has access to, which matches standard Claude Desktop. The Claude tab still refuses protected folders, among them `~/.ssh` and the app's own data folder.

**A list of roots.** Users may attach only folders that sit inside one of the listed paths:

```json
["~/Documents/Claude", "/Volumes/Shared/Projects"]
```

**An empty list.** With the value `[]`, nothing can be attached and Code sessions don't start. The agent keeps two places to work: its own sandbox scratch space, where it can create files, and the files that Claude Desktop keeps for the user, such as skills, live artifacts, and memory notes. It can neither read nor write the rest of the user's filesystem, with one exception. Programs that run as the user, such as local MCP servers, plugin hooks, and mods, can still give it a path to those files.

An unset value and an empty list are therefore opposites: the first is the most open state and the second is the most closed.